Two engineers at a nonprofit want a grant-writing agent that can start a slow budget simulation and keep drafting. One has already written a request-and-reply loop around Claude Opus 5.6. The other would rather not maintain it.

Claude Platform has an option for each. Async tools on the Messages API assume that the application runs the tool loop. The app answers the simulation call with a `tool_result` block marked `status: "running"`, tracks the call, does the waiting, and sends the outcome when it's ready. That fits the engineer with a working loop, and the feature is stable on select models. For the engineer who wants Anthropic to run the tool loop, the option to look at is async tools in Claude Managed Agents.